A freelance developer's Python agent reads a dozen supplier invoices, looks up each vendor and writes a short report. A full run uses about 40,000 tokens. After reading about agents that run out of room, he wonders whether his should shrink its history along the way too.

It should not. SDK-based automatic context compaction, which the `compaction_control` parameter turns on in the Anthropic Python SDK (0.74.1 or later), replaces the conversation history with a model-written summary once a token threshold is passed. The Claude Cookbook tutorial of November 24, 2025 advises against it for short tasks: if the work completes within 50k-100k tokens, compaction adds unnecessary overhead. Each compaction requires the model to generate a summary, and summaries lose some detail.

He leaves `compaction_control` out. Should the job grow far longer, he can add it, or use the recommended server-side compaction on Opus 4.6.